**One plugin folder for two audiences**

A single plugin folder can serve people in claude.ai chat and Cowork as well as developers in Claude Code, because each surface skips the components it doesn't load. A Team or Enterprise organization building such a plugin should check each included component against plugin feature support across platforms before promising a behavior to people who only use chat.